**A `server_unavailable_` reason: try again later**

Gabriel, the lone administrator at a nonprofit, tested his gateway yesterday and saw the provider judge Claude's action. Today the same test gave no decision, though he changed nothing, and he is about to start rewriting his configuration.

His Claude Desktop diagnostic report has a `no_verdict` line whose reason begins with `server_unavailable_`. Such a reason means the provider couldn't run the Auto mode review this time. Gabriel runs the test again later in a new session, and if the line keeps appearing, he shares the report with his Anthropic representative. One reason with this prefix is different: `server_unavailable_disabled` means the provider has turned the review off, and it is handled like `server_unsupported`, by using a provider and model that run the review.